**Our Ruby app resends leftover thinking from a refused stream. Isn't the middleware supposed to remove it?**

Not in Ruby. `Anthropic::BetaRefusalFallbackMiddleware`, the client-side refusal fallback middleware (beta) in the Claude Ruby SDK, removes the `fallback` blocks that mark model handovers and nothing else from that turn. Python and TypeScript behave the same way. After a fallback partway through a stream, you leave out the turn's earlier blocks yourself before sending the history again. For comparison, C#, Go, and Java drop thinking blocks, `connector_text`, every `tool_use`, and each `server_tool_use` with no result that come before the last `fallback` block.

PHP sits in between. On streaming requests, its `RefusalFallbackMiddleware` also removes unanswered `tool_use` blocks, and the other blocks remain your responsibility.